Network reach, meaning what an agent's sandbox can connect to, is controlled in a different place for each Claude Managed Agents (beta) environment type. For a cloud environment, where Anthropic runs the sandbox, you set network rules on the environment itself. For a self-hosted sandbox, where tools run on your infrastructure, your own network policy decides, and you operate the network limits of the hosts that run the worker program.